**Code review: metrics in an eval runner for a Claude agent**

The pull request adds performance columns to a runner that evaluates a tool-using agent built on the Claude API. Four changes are requested.

**1. Token counts.** The runner estimates tokens from the length of the prompt and reply strings. Please replace this with the values in each response's `usage` block, stored per row: input, output, cache-read and cache-write. Length-based guesses can be wrong by enough to reverse a cost comparison.

**2. Pricing.** All rows are multiplied by a single assumed rate. Cost needs to come from the recorded tokens and the actual model for that row, with cache rates applied. The total also folds in the LLM judge, the model that scores outputs. Move that into `judge_model` and `judge_usage`, so that grading expense neither masks nor dampens the difference between the variants under test.

**3. The latency timer.** It starts before the worker acquires the semaphore and stops after post-processing, with the retry loop and its backoff sleeps in between. Under that arrangement, bad luck with transient errors reads as model slowness. Time only the last, successful request for the model-latency column. Keeping the existing measurement as a separate total wall-clock figure is fine.

**4. Granularity.** There is one record per episode, meaning per full agent run. Add tokens, cost and timing for every model call and every tool call. Without that breakdown, nobody reading the results can tell a slow tool from a slow model.